**Reject, don't crash: bad input during Python signature checks**

Missing headers, a non-integer timestamp, one over 300 seconds off, an undecodable secret and an empty key (which lets anyone forge signatures) should each yield `False` when a Python AI security server authenticates Inference hooks requests (Claude Enterprise only). The core computation uses the `webhook-id`, `webhook-timestamp` and `webhook-signature` values plus the raw body:

```python
key = base64.b64decode(secret.removeprefix("whsec_"), validate=True)
payload = f"{message_id}.{timestamp}.".encode() + body
expected = b"v1," + base64.b64encode(
    hmac.new(key, payload, hashlib.sha256).digest()
)
valid = any(hmac.compare_digest(expected, c.encode()) for c in signatures.split())
```

Encoding each candidate avoids the exception that `compare_digest` raises for non-ASCII `str`. Libraries from Standard Webhooks exist for most languages, but the standard library's `base64`, `hashlib`, `hmac` and `time` suffice.